**Q: One part of my Claude 3D model is wrong. Is describing it in words my only way to fix it?**

Asking in the chat works, but Claude 3D Builds (beta on Pro, Max, and Ultra plans) also puts editing tools in the artifact itself. To point at the problem, click "Change," click or circle the spot on the model, and describe what should be different. When you know the exact size you need, open Parts, select the part, and type the new value. If you would rather draw the shape on your own, click "Edit by hand." Hand edits can leave the steps in the Build it view out of date, and clicking "Update" has Claude refresh them.